A developer building a podcast show-notes generator on the Claude API timed her current setup on Monday using twenty transcripts. On Thursday she timed two alternatives on a different batch and now wants to compare the three columns.

A measured latency search, which weighs many speed changes on an eval (a scored task set), makes its comparisons in passes. A pass runs a set of configurations over the same tasks, interleaved, and the baseline is always among them. A configuration is one combination of model, effort and thinking, and the baseline is the current setup.

Her Monday and Thursday timings don't form a pass: the tasks differ, the runs weren't interleaved, and Thursday had no baseline. She would run all three over one set of transcripts, interleaved. If that set is the whole eval, less any tasks set aside, it is a full pass.